**Q: Which role should a Grafana service account have? I'd like to know what each one can actually do.**

The grafana-api skill's reference, from the grafana plugin in anthropics/claude-tag-plugins, describes three service account roles:

- `Viewer` can read dashboards and run datasource queries.
- `Editor` can create and edit dashboards, annotations and silences.
- `Admin` covers users, datasources and service accounts.

An account that only reads dashboards and runs queries fits `Viewer`, while one that posts annotations or creates silences needs `Editor`. The org role is not the whole picture, though. Folder-level permissions can grant more or less than the org role on specific folders, so access inside a given folder may differ from what the role suggests.